A hobbyist named Theo built a chat bot for his hiking club with the Claude Agent SDK for TypeScript. To pick up yesterday's conversation, he saves every message and replays all of them, Claude's own replies included, into the stream of input for a new session. After an upgrade, his logs fill with warnings.

Release 0.3.345 deprecated passing `assistant` or `compact_boundary` messages to a `query()` prompt stream or to `streamInput()`. From that release on, such messages produce a warning, and a later release will refuse them, so Theo's replay has a limited life.

The supported way to continue a chat is `resume`. Theo should stop feeding `assistant` and `compact_boundary` messages back in as input and use `resume` to carry on the earlier conversation instead.